**Why chats and tasks appear although the tab keys are `false`**

An administrator of Claude Desktop on third-party platforms (3P) may set `chatTabEnabled` or `coworkTabEnabled` to `false` and still find that users get chats and tasks. The cause is Unified Claude, which combines chats and tasks in one Claude tab and is on by default in current versions. While that default holds, or whenever `desktopHome` is set to either `standard` or `off`, the app ignores both keys along with `chatAdvancedFileAnalysisEnabled`. Code stays separate and still follows `isClaudeCodeForDesktopEnabled`, because the remaining settings continue to apply.